**On-call checklist: no turn completes and a model gateway is in the path**

Use this list for a self-hosted Claude Managed Agents server that reaches the model through a model gateway, when all turns fail regardless of reply length. Work from the top.

**1. Address and credential.** Confirm that the gateway's address is right and that its credential is right. These two checks come before anything else.

**2. The gateway's own log.** Look for an entry showing that the gateway refuses part of the request. If you find one, change the gateway so that it meets the model gateway requirements for self-hosted Claude Managed Agents.

**3. Streamed calls.** Find out whether the gateway accepts them. One that refuses them makes every turn fail for as long as streaming is on. Ask the gateway's owner to make it accept streamed calls.

**4. Fallback when the gateway can't be made to accept them.** Turn off streaming, in this order:

- Bring the read timeouts of the gateway and its proxies up to `limits.model_call_timeout`. The default is 20 minutes.
- If the server uses a provider other than `gateway`, remove the settings that `gateway` doesn't accept and then switch to `gateway`. A leftover setting such as `inference.model_fallback` keeps the server from starting.
- Set `inference.gateway.streaming` to `false` and apply the change.

A server that's already on the `gateway` provider skips the middle item.

**Out of scope for this list.** If short replies work and only long ones fail, the problem is a different one. Its fix is gateway buffering when replies stream, or read timeouts when they don't.